**`/model`, `/effort`, `/color`, and `/rename` in Claude Code cloud sessions**

`/model`, `/effort`, `/color`, and `/rename` behave differently in a Claude Code cloud session, which runs on cloud infrastructure, than they do in a terminal. They don't open the terminal picker or slider. Each one takes its value as an argument typed after the command:

```
/model sonnet
```

The argument forms follow each command's own availability notes, so those notes still apply when the command is used in the cloud.